When a conversation on the Claude API nears its token limits, older tool calls and their results can be cleared automatically. That was the first strategy offered by context editing, which Anthropic released as a beta on September 29, 2025. Automatic handling of thinking blocks followed about a month later, on October 28, 2025. The identifier for that addition, thinking block clearing, is `clear_thinking_20251015`.